On a narrow laptop terminal, Beatriz sees the status of each background Claude Code task cut off mid-sentence. She has been entering each full conversation just to read the end of one line.

The peek panel in agent view (`claude agents`, research preview) shows that line without leaving the list. She selects a row and presses `Space`. The panel opens with the sentence the row clips at the terminal edge, chosen by the session's state:

* Waiting on her: the exact question, above the reply input
* Finished: the result
* Working: the full status sentence

Any pull requests linked to the session come next. Most of the time this is enough, and the full transcript can stay closed. With the panel open, `↑` and `↓` move to adjacent sessions, and `→` attaches, which means entering the full conversation.